Double negatives, nested clauses and vague pronouns fill the "advanced" tests for a mortgage-calculator chatbot on the Claude API. Its developer added them because the original tests seemed too easy. The arithmetic underneath never changed, but scores dropped, and he took that as a sign of a more demanding eval.

An eval case's difficulty should come from the problem, not from the prompt. When hard-looking cases are merely worded obscurely, the score measures prompt-deciphering instead of the skill under test.

The check during a close read of sampled cases is to ask whether each hard case would remain hard if stated clearly. For those that would not, he restates the problem plainly and makes the problem itself harder, for example a loan whose rate changes partway through combined with irregular extra payments.